**Decision guide: supplying GitHub identity tokens to the Anthropic SDK in a long job**

With Workload Identity Federation (WIF), the Anthropic SDK exchanges a GitHub OIDC token for a short-lived access token to the Claude API. GitHub's token is good for only about 5 minutes after issuance, while `ACTIONS_ID_TOKEN_REQUEST_URL`, the endpoint that issues it, works for the whole job. How you deliver the token depends on job length and SDK language. In every case the workflow grants `id-token: write` alongside `contents: read` under `permissions`.

**The job finishes within the Anthropic token's lifetime.** Fetch once, before the script runs, into the file that `ANTHROPIC_IDENTITY_TOKEN_FILE` names:

```bash
curl -sS -H "Authorization: Bearer $ACTIONS_ID_TOKEN_REQUEST_TOKEN" \
  "$ACTIONS_ID_TOKEN_REQUEST_URL&audience=https://api.anthropic.com" \
  | jq -r .value > "$ANTHROPIC_IDENTITY_TOKEN_FILE"
```

**The job runs longer, and you keep the file.** The SDK goes back to `ANTHROPIC_IDENTITY_TOKEN_FILE` each time it refreshes the access token, so the contents must be fresh at that moment. Either rerun the command above periodically, or put it in a background loop that keeps overwriting the file.

**The job runs longer, and you would rather skip the file.** Give the SDK a token provider that calls `ACTIONS_ID_TOKEN_REQUEST_URL` directly. This replaces the file path as the source of the identity token.

**The code is written in Java.** The token provider option is unavailable there. A Java job uses `ANTHROPIC_IDENTITY_TOKEN_FILE`, and if it outlives the Anthropic token it needs the repeated fetch or the background loop.